Analysis without manual data extraction is one of the capabilities claimed for a Claude plugin that works on Yardi data. Alongside it, the plugin's marketplace listing says that users can explore strategic scenarios and pose complex operational questions. The grounding for these activities is Yardi data that the listing calls accurate and enterprise-grade. These claims describe Yardi Virtuoso.